Anthropic's announcement that Claude Sheets was generally available named four features that users could newly use. Connected sheets fill a tab from a connector and refresh it with a click. Dynamic sheets let a user test scenarios with sliders and trace any number to its formula. Custom visuals put a described chart on the grid. Walkthroughs are step-by-step tours of a large sheet, given by Claude.